Tracing how the Model Context Protocol (MCP) Skills extension has changed starts with the decision log, `docs/decisions.md`. Archived design work is kept in `docs/archive`, and implementations are covered in `docs/implementations.md`. All three belong to the Skills Over MCP Working Group and share one GitHub repository with the extension's specification: modelcontextprotocol/ext-skills.